# Code review: a Claude API tool handler in Python that stops after one round

The submitted function handles tool use with the Anthropic Python SDK. Here `chat` calls the Claude API and returns the full message, the two `add_` helpers append to the message history, and `run_tools` executes the tools that a response requests and returns tool result blocks.

```python
def answer(messages):
    response = chat(messages)
    tool_result_blocks = run_tools(response)
    add_user_message(messages, tool_result_blocks)
    return chat(messages)
```

**Only one tool round is handled.** If the second response asks for another tool, the function returns that request as though it were the answer. The exchange should continue until Claude stops requesting tools: a response with no tool request is final, and any other response calls for running the tool and going around again.

**Claude's response never enters the history.** Each response belongs in `messages` as an assistant message, appended before the code checks for a tool request. The tool result blocks then follow as a user message, ahead of the next call.

**Suggested replacement.** The Claude Academy course "Building with the Claude API" gives this shape, which fixes both problems:

```python
def run_conversation(messages):
    while True:
        response = chat(messages)

        add_assistant_message(messages, response)

        # Pseudo code
        if response isn't asking for a tool:
            break

        tool_result_blocks = run_tools(response)
        add_user_message(messages, tool_result_blocks)

    return messages
```

The `if` line is pseudo code and has to be replaced with a real check before this runs. Because the append comes before that check, the final answer is also in the returned `messages` list.